Transcripts from Cowork, Claude Code, and other Claude apps and agents are retrievable through Anthropic's Compliance API, which can also list the sessions that users run there. Both tasks use the same credential: a Compliance Access Key (prefix `sk-ant-api01-`) holding `read:compliance_user_data`. That scope is also the one that retrieves claude.ai chats, files, and projects.